**I run MCP servers over stdio and figured the MCP authorization spec covers their security. Someone told me it doesn't. So who looks at secrets and isolation for stdio?**

They're right. The Model Context Protocol (MCP) HTTP authorization specification does not apply to stdio and other non-HTTP transports. For those transports, the MCP Security Interest Group covers what it calls transport-adjacent security: secrets handling, process isolation and unauthenticated surface area. Security on the wire is a separate matter. TLS, mTLS (mutual TLS) and certificate handling are out of scope for the Security Interest Group and belong to the Transports Working Group. The two groups do meet on some topics, namely stdio process isolation and the unauthenticated method surface.